A platform engineer wants her plugin test to mimic a real customer project. Her setup script writes a `CLAUDE.md` and an `.mcp.json` into the test workspace, yet Claude behaves as though neither took effect.

This is how `claude plugin eval` (Claude Code v2.1.269 or later) isolates a run. No project `.claude/` directory, `CLAUDE.md`, or `.mcp.json` loads as configuration, whether it sits above the workspace or inside it. Files written by a case's `scaffold_script`, the setup script enabled with `--scaffold`, are no exception.

Listing a real project in `add_dirs` doesn't change this, since directories in `add_dirs` grant read access only. To make an MCP server, skill, agent, or hook available to a case, she ships it in the plugin under test and keeps the `scaffold_script` for files and git state.